**What is the user-research skill in Anthropic's Design plugin, and what makes it kick in?**

It is a skill in the Design plugin of Anthropic's knowledge-work-plugins GitHub repository, defined in the file `design/skills/user-research/SKILL.md`. Its purpose is to help plan, conduct and synthesize user research studies. The skill's description lists five trigger phrases: "user research plan", "interview guide", "usability test", "survey design" and "research questions". Those phrases are not the only way in, because the description also says to use the skill when the user needs help with any aspect of understanding their users through research. A request such as "help me write an interview guide" contains one of the listed phrases, and a looser request about learning what users need falls under the broader condition.